**`allowManagedDomainsOnly` and `allowManagedReadPathsOnly`: security fix**

`allowManagedDomainsOnly` and `allowManagedReadPathsOnly` are two Claude Code settings that were affected by a security bug. Both were ignored when a higher-priority managed-settings source lacked a `sandbox` block. Claude Code 2.1.126, released on May 1, 2026, fixed the bug, so that a missing `sandbox` block in the higher-priority source no longer caused the two settings to be disregarded.